**Next-cycle planning in the MCP release cycle**

Next-cycle planning is a milestone defined by SEP-3398 (Release Cycle Updates), a Model Context Protocol (MCP) process proposal created 2026-09-17 and accepted 2026-10-14. It starts work on the following specification release 2 months before the current release, while the current one is still being stabilized. Measured from the other end, that start falls 8 months ahead of the following release. Planning for that next cycle wraps up on the day the current specification is released, and its Core Maintainer review window opens on that same day.